A legal team asking which terms govern access should look to the company's own agreement with Anthropic. That agreement can include documents such as the Service Specific Terms, the Internal use only terms, and the Commercial Terms of Service. The team should also note that the feature is still in beta. This holds for Enterprise Frontier Safeguards (EFS) on Claude Models on Google Cloud (Anthropic managed), Claude Platform on AWS, and Claude Platform.